A freelance paid-media consultant named Yewande is comparing tools and wants an inventory before she commits. A broad description is not enough for her; she would like the names of the pieces she would get with the Whatagraph Marketing plugin for Claude.

Its marketplace listing names these seven among what it includes:

- `account-changes`, for what changed in the ad accounts
- `add-missing-data`, for figures held outside the connected ad platforms
- `budget-pacing`, for spend against plan
- `client-setup`, for one view of a client's marketing
- `creative-review`, for ad images viewed next to their results
- `daily-check`, for a morning look at every client's accounts
- `portfolio-check`, for a read-only health sweep across all clients

The same list also shows a Whatagraph connector. Yewande can match each name against a task in her own week.